`POST /v1/messages/count_tokens`, the Claude API's token counting endpoint, is stateless, meaning it retains nothing from one request to the next. Comparing two versions of a file therefore takes two separate calls, one for the old version and one for the new. The caller computes the difference by subtracting one `input_tokens` value from the other. Each call names the model ID that will be used for inference, since counts are model-specific.